**The bare prompt "Please solve the following task:"**

"Please solve the following task:" is the starting prompt in the Python evaluation pipeline of the Claude Academy course "Building with the Claude API". It is followed only by the test case's `task` value and carries no formatting instructions. As a result, the output is likely to be more verbose than needed, and the course's example run, whose model version is not specified, did return quite verbose responses. The course addresses this by iterating on the prompt design.

```python
prompt = f"""
Please solve the following task:

{test_case["task"]}
"""
```